Between shifts, a paramedic studies three subjects in different places and keeps losing track of what he has covered and what still needs work. Kuliko AI, a partner plugin in the Claude marketplace, makes claims about both problems. On deciding what to study, Kuliko says its product adapts to the user's learning, tracks progress and helps the user focus on what to practice next. On keeping things together, Kuliko says every subject is organized in one study library and that everything stays connected to the user's Kuliko account. Because of that link to the account, the listing states, subjects, study materials and progress are "always available wherever you learn". The paramedic would connect his Kuliko study library by adding the plugin to Claude.